Multi-tenant isolation in Claude's Microsoft 365 connector keeps each organization's data separate for work or school accounts. The server uses the common tenant configuration, so it accepts tokens from any Microsoft Entra ID tenant. Each user's token contains the organization's tenant ID in the `tid` claim, which is validated. Graph API tokens obtained through On-Behalf-Of (OBO) are automatically scoped to the user and their tenant. Cross-tenant token access is prevented cryptographically by the design of Microsoft Graph's OAuth 2.0 implementation.